MCP Prompts are pre-defined templates or instructions that guide interactions with a language model. A Model Context Protocol (MCP) server provides them as one of its three primitives, the building blocks for adding context to models in specification version 2026-07-28. The other two server primitives are Resources, which carry data or content, and Tools, which are executable functions.